# How to port a browser-plus-desktop agent from Python to TypeScript

Both Anthropic SDKs carry the beta browser and computer toolsets, which let Claude work in a browser and on a desktop in one request. In the snippets, `MyBrowser` and `MyDesktop` are your own driver classes; `backend`, `display`, the URL policy, `confirm`, `client` and `messages` are values you provide.

**1. Start from the Python version.** A `with` block holds both instances, and the tool runner executes the loop.

```python
with (
    MyBrowser(backend, url_policy=url_policy) as browser,
    MyDesktop(display, confirm=confirm) as desktop,
):
    runner = client.beta.messages.tool_runner(
        model="claude-opus-5-6",
        max_tokens=1024,
        tools=[browser, desktop],
        messages=messages,
        stream=True,
        run_tools_eagerly=True,
    )
    for stream in runner:
        print(stream.get_final_message())
```

**2. Rename the identifiers.** `url_policy` becomes `urlPolicy`, `tool_runner` becomes `toolRunner`, and `get_final_message()` becomes an awaited `finalMessage()`. The flag that lets a call start while the response is still arriving, `run_tools_eagerly`, is spelled `runToolsEagerly`. The parameter `max_tokens` keeps its name.

**3. Replace `with` by `try`/`finally`,** closing both instances explicitly, and iterate with `for await`.

```typescript
const browser = new MyBrowser(backend, { urlPolicy });
const desktop = new MyDesktop(display, { confirm });
try {
  const runner = client.beta.messages.toolRunner({
    model: "claude-opus-5-6",
    max_tokens: 1024,
    tools: [browser, desktop],
    messages,
    stream: true,
    runToolsEagerly: true
  });
  for await (const stream of runner) {
    console.log(await stream.finalMessage());
  }
} finally {
  await Promise.all([browser.close(), desktop.close()]);
}
```

**4. Adjust any hand-written loop.** Without the tool runner, Python answers a call with `tool_result` on the instance whose `toolset_name` matches the call's. In TypeScript the method is `toolResult` and the instance property is `toolsetName`, compared against the call's `toolset_name`. In either language, record failed calls separately for each toolset within a turn, and reply to a skipped call using the skipped-call text of its own toolset.